**I thought storing a prompt in the cache was free and you only paid when reading it back. Why does Claude Opus 5 list three caching prices?**

Writes are billed too, and on Claude Opus 5 they cost more than the $5 / MTok (per million tokens) base input price. The three prompt caching rates for this model are:

- 5-minute cache write: $6.25 / MTok
- 1-hour cache write: $10 / MTok
- Cache read: $0.50 / MTok

The saving comes from reads, which on Claude Opus 5 are 10% of the base input price; that percentage differs on other models. There is also a size floor: the minimum cacheable prompt length on Claude Opus 5 is 512 tokens, so a prompt needs at least that many to qualify.